Two features are on a ski trip app's roadmap. One ranks resorts by crunching recent snowfall numbers. The other answers policy questions by quoting resorts' long terms pages. Both begin with a search, and the developer asks whether each needs its own search setup.

On Claude Platform the web search entry is identical in both, and only its partner changes. The ranking feature is a research agent, where code execution analyzes what search finds:

```json
{
  "tools": [
    { "type": "web_search_20260209", "name": "web_search" },
    { "type": "code_execution_20260521", "name": "code_execution" }
  ]
}
```

The policy feature is cite-then-fetch, where web fetch retrieves the full content of the relevant results:

```json
{
  "tools": [
    { "type": "web_search_20260209", "name": "web_search" },
    { "type": "web_fetch_20260209", "name": "web_fetch" }
  ]
}
```